`mount_path`, spelled `mountPath` in the Java and PHP SDKs and `MountPath` in the C# and Go SDKs, is a field the API returns on a session's memory store resource in Claude Managed Agents (beta). Its value is the full path of the directory that holds the store's local copy in a self-hosted sandbox, for example `/mnt/memory/user-preferences/`. Every attached store has one directory of its own, following the pattern `/mnt/memory/<store>/`.